**Runbook: closing out a preserved-thinking migration**

Run these steps once an application's fixes for preserved thinking on the Claude API are measured. Preserved thinking is the check, on models such as Claude Mythos 5.2 and Claude Haiku 5.5, that ties a `thinking` block's `signature` to the conversation that produced it. A *capture* is a recording of the request bodies the application sent.

**1. Inspect version control.** Confirm that no capture was ever committed. Captures belong outside the repository or under an ignore rule. They hold the conversation as end users had it, and masking was never an option: the check compares bytes, so a redacted capture measures nothing useful.

**2. Look for derived data.** An eval set built from captures falls under the same rule and must not be committed.

**3. Account for machines.** The Python scripts `drop_block_probe.py` (replays captures) and `prefix_diff.py` (compares consecutive requests) should have run only on a machine that may hold this user data. List where the files were placed.

**4. Find saved diff output.** Output from `prefix_diff.py` is not safe to share, because its attribution lines quote whatever changed. A line looks like this:

```text
tools: lookup_order description changed at char 23: "...order by id." -> "...order by id. Today is 2026-09-02."
```

**5. Rotate the MCP token.** If requests used an MCP server, its `authorization_token` sits in the captured body and was replayed as the harness sent it, since the connector's tools are part of the comparison. It should have been test-scoped; rotate it now. The headers `x-api-key` and `Authorization` should be absent altogether, because a capture takes only the body and the `anthropic-beta` header.

**6. Delete the captures.**